# A conversation about a version that members cannot see

*Two administrators of a Claude Enterprise organization are looking at a plugin whose newest version is withheld from members.*

**Rosa:** If members don't get this version, can we still look inside it?

**Dev:** Yes. The Plugins API returns the stored `.zip`, as `application/zip`, from `GET /v1/organizations/plugins/{plugin_id}/versions/{version}/content`, and it does so whatever the content scan concluded. Our Enterprise Admin API key has `read:plugins`, which covers it.

**Rosa:** Then I'll put `latest` in that path.

**Dev:** The download wants an actual version ID. `latest` works on the endpoint that reads one version's record, where it means the plugin's `latest_version_id` at the moment of the request. Resolve it first with the Python SDK:

```python
client = anthropic.Anthropic()

version = client.organization.plugins.versions.retrieve(
    "latest",
    plugin_id="plugin_01Hq3vX8kZcN2mB7pR4tY9wL",
)
print(version.id, version.manifest_version)
```

The first argument is either `latest` or a version ID, and this read also uses `read:plugins`. You could instead copy `latest_version_id` or `served_version_id` from the plugin itself.

**Rosa:** A member owns this plugin. Does the download show up anywhere?

**Dev:** It can. The Compliance API Activity Feed may record a `claude_plugin_archive_accessed` event. It identifies our key as `api_actor`, along with the plugin, its marketplace, the version and the owning member, all by ID and with no names. Downloading again can add another event.

**Rosa:** So the feed tells me every time someone pulled an archive?

**Dev:** No. The API hands over the files even when the feed records nothing, and downloads of organization-owned plugins' archives are not recorded there at all.